After pushing MCP tunnel images that trust your forward proxy, a Claude Enterprise deployment on Helm has to be pointed at each one you built. A pull Secret, named under `imagePullSecrets`, must exist before you deploy, and the rendered chart should show your digests on the images. The pins themselves are `repository` and `digest` values in `values.yaml`, reusing the `gateway` and `tunnel` keys already there. For example, a custom `tunnel-client` goes under `tunnel.client.image`, while `tunnel-gateway` uses `gateway.image`:

```yaml
tunnel:
  client:
    image:
      repository: registry.example.corp/tunnel-client
      digest: <your-client-digest>
```